Fable and Mythos models support Claude Platform's browser use tool, which lets Claude navigate, read, and interact with webpages in a browser that your application runs. The Fable model IDs are `claude-fable-5-2`, `claude-fable-5-1`, and `claude-fable-5`. The Mythos model IDs are `claude-mythos-5-2`, `claude-mythos-5-1`, and `claude-mythos-5`. A Messages API request to any of these can include a `tools` entry of type `browser_toolset_20260801`.